**One function, one pod, nobody else**

A public library tags new catalog entries from a Lambda function and writes reading suggestions from an EKS pod. The developer wants those two programs to reach the Claude API, and no neighbor in the account or cluster.

Workload Identity Federation (WIF) lets AWS workloads trade a signed identity token for an Anthropic token, and the `subject_prefix` in a federation rule's `match` block limits who qualifies. An exact value with no trailing `*` ties a rule to a single identity. For the function, that value is the full IAM role ARN, `arn:aws:iam::<account>:role/<role-name>`:

```json
"subject_prefix": "arn:aws:iam::123456789012:role/catalog-tagger"
```

For the pod, it is the Kubernetes subject `system:serviceaccount:<namespace>:<name>`:

```json
"subject_prefix": "system:serviceaccount:library:suggestions"
```

Written this way, other IAM roles in the account and other Kubernetes service accounts don't match. A trailing `*` would turn either value into a prefix match.